**I could register a "message the user" tool only once a Claude Sonnet 5.5 run gets long enough to need it. Good idea?**

Having the tool is right, but the timing isn't. Declare it in the first request of the session so that the `tools` list (`Tools` in C# and Go) doesn't change later.

Its purpose is to let Claude Sonnet 5.5 show exact text partway through a long turn, for instance a code snippet or a question it needs answered. Longer notes between tool calls reach the user as summaries in progress-update `thinking` blocks, which doesn't suit content that must appear word for word. Tell the model to use the messaging tool only for that kind of content.